An extra, identical plugin version is the cost of rerunning skill registration in the Claude Plugins API. Uploading the same files once more is what reruns it, and the duplicate is normally served immediately, which means content scanning can take the plugin from members. Neither an `x-should-retry: false` header on the first error nor a first scan still in `processing` is a reason to hold back. After a successful response, the version it names is the one to use. This procedure answers the error `registration_pending`.